**Q: If I put nothing in HKLM except the switch that lets WSL inherit Windows settings, will Claude Code treat that as an empty policy and ignore the real rules I keep lower down?**

No. The switch is `wslInheritsWindowsSettings`, the managed setting that has Claude Code on WSL read from the Windows policy chain. A Windows source whose only content is this key, with the value `true` or `false`, doesn't count as a policy source. A lower-priority source still supplies the policy. This source, for example, displaces nothing:

```json
{
  "wslInheritsWindowsSettings": true
}
```

Watch the value, though. On Claude Code v2.1.282 or later, an admin-controlled source with a value other than `true`, `false` or `null` does count as a present admin document.